# Before and After: Refactoring a File Export Loop for Managed Agents in C#

A scheduled job uses Claude Managed Agents (beta) to generate charts, and the agent saves them in `/mnt/session/outputs/`. The first version of the export loop looked like this:

```csharp
await foreach (var file in files.Paginate())
{
    using var download = await client.Files.Download(file.ID);
    await using var target = File.Create(file.Filename);
    await (await download.ReadAsStream()).CopyToAsync(target);
}
```

Two things are wrong with it. The loop tries to download every listed entry, although an entry should be fetched only when its `Downloadable` property is `true`. It also lets `file.Filename` determine where data is written, and that string was chosen by the agent or by whoever uploaded the file, not by the job.

The revised version creates a folder per session, filters the entries and names each local file by its ID:

```csharp
var outDir = Directory.CreateDirectory(Path.Combine("session_files", session.ID));
var files = await client.Beta.Files.List(new() { ScopeID = session.ID, Betas = ["managed-agents-2026-04-01"] });
await foreach (var file in files.Paginate())
{
    if (file.Downloadable != true) continue;
    using var download = await client.Files.Download(file.ID);
    await using var target = File.Create(Path.Combine(outDir.FullName, file.ID));
    await (await download.ReadAsStream()).CopyToAsync(target);
}
```

The list call pairs `ScopeID`, which selects the session, with the `Betas` value that the filter needs. Because the saved files now have IDs for names, adding `Console.WriteLine($"{file.ID} {file.Filename}");` at the end of the loop body gives the job's log a mapping from each ID to the chart's original name. A job that starts the export right after the session goes idle should also list again when a chart is missing, since listing can take a few seconds.